While packaging her first Claude Code plugin, Anneke, a mobile developer, wonders whether she can arrange the files however she likes and whether she must create an empty folder for every kind of component.

The answer to both is no. In a Claude Code plugin, each kind of component (skills, agents, hooks, MCP servers) goes in a fixed location under the plugin root. The plugin root is the plugin's own directory, the one passed to `--plugin-dir`. Skills live in `skills/`, agents in `agents/`, hooks in `hooks/hooks.json`, and MCP server definitions in `.mcp.json`. Only the directories actually used need to be added. Anneke's plugin has one skill, so this layout is enough:

```text
release-helper/.claude-plugin/plugin.json
release-helper/skills/changelog/SKILL.md
```

She loads it for one session by passing the root:

```bash
claude --plugin-dir ./release-helper
```